# Code review: guardrail variables for Claude Code

The change under review adds an `env` block to `~/.claude/settings.json` and a launch script.

```json
{
  "env": {
    "CLAUDE_CODE_STRICT_INLINE_SHELL_RM_PROMPT": "1",
    "CLAUDE_CODE_STOP_HOOK_BLOCK_CAP": "0"
  }
}
```

```bash
export CLAUDE_CODE_SUBPROCESS_ENV_SCRUB=1
claude
```

**Move the strict `rm` variable.** `CLAUDE_CODE_STRICT_INLINE_SHELL_RM_PROMPT=1` makes Claude Code flag more of the `-c` scripts it can't check, including scripts that mention neither `rm` nor `rmdir`. It belongs in the environment that launches Claude Code, not in a settings `env` block, so export it in the script. Please also confirm two conditions: Claude Code is v2.1.299 or later, and `CLAUDE_CODE_DISABLE_INLINE_SHELL_RM_PROMPT` isn't `1`, since that value leaves the strict variable with no effect.

**Reconsider the `0` cap.** A Stop or SubagentStop hook can block a turn from ending. `CLAUDE_CODE_STOP_HOOK_BLOCK_CAP` limits how many times in a row it may do so before Claude Code overrides the hook and ends the turn anyway, and the default is 8. A value of `0` disables the cap entirely. The description says the hook sometimes needs about a dozen passes, so raising the number covers that need and keeps a limit.

**The scrub line is fine, with a caveat.** `CLAUDE_CODE_SUBPROCESS_ENV_SCRUB=1` removes credentials from the environments of subprocesses Claude Code starts, such as Bash commands, hooks and stdio MCP servers. A credential is recognized by its variable name or by its value. GitHub tokens and proxy settings are left in place, so subprocesses still receive them. Jobs using `claude-code-action` get this variable automatically when `allowed_non_write_users` is configured.